**Q: I'll happily pay extra for quicker generation from Claude. What do I get, in numbers, and what are the limits?**

Fast mode is the Claude Platform feature for that trade. It delivers up to 2.5 times more output tokens per second.

Three qualifiers come with the number. First, 2.5 times is a ceiling ("up to"), so don't plan on it for every response. Second, the figure measures the rate of output tokens. Third, fast mode is available on supported models only, so confirm that your model is one of them before designing around it.

Billing is at premium pricing. That makes fast mode a fit where output speed is worth more to you than cost, for example an interactive tool that generates long drafts while someone waits.